**How to start an agent's evals and keep them useful**

An eval runs test cases against an agent and uses graders to score the results. These steps follow Anthropic's December 14, 2026 article "Don't let infrastructure slow down your agent build," part of its Notes from the Field series.

1. **Agree on the format in week one.** Ask for a schema that defines test inputs and expected answers, and for 5 test cases written by experts. Expect to involve the business sponsor, the experts, data governance and system owners, and expect that expert availability and data access sign-off may cause delays.
2. **Staff the evaluation harness.** The harness is the tool that runs the cases and scores them. Request a named engineer who has time to build the runner and the first graders. A lack of dedicated engineering bandwidth is what can hold this up.
3. **Settle who owns what.** The article suggests that the team building the agent owns the evaluation harness and the observability platform, and that the business owns the test set and the expert time to review results. System owners take the MCP servers in front of their systems and the capacity behind them, while security and data governance take access and retention.
4. **Sample production runs.** Turn new failures into test cases, which supplies fresh samples and grows the test set.
5. **Refresh when the process changes.** Evals need maintenance to give a high-quality signal. When the business process changes, refresh the test cases and the frozen copy of the data that they draw on.
6. **Check the graders.** Have experts confirm regularly that the graders still score correctly.